**Our script for a budget-capped Claude Managed Agents session has no `version` in the `agent` object, and the repo-review script does. Did someone leave a field out?**

Nothing is missing. Both are ways to reference an existing agent on `POST /v1/sessions` under the `managed-agents-2026-04-01` beta. A session with a spend cap can be created with just a type and an ID:

```json
"agent": { "type": "agent", "id": "agent_abc123" }
```

A session that mounts a GitHub repo can name a version as well:

```json
"agent": { "type": "agent", "id": "agent_abc123", "version": 1 }
```

Either way, the two scripts send the same companion fields, `"environment_id": "env_abc123"` and `"async_tools": {"type": "enabled"}`. A bare string, `"agent": "agent_abc123"`, is also accepted.